Managed Agents: Knowledge Wiki is a deal-room knowledge wiki built with Claude Managed Agents and published in Anthropic's claude-quickstarts repository. It distills a document corpus once into a versioned wiki held in a memory store. The distillation happens in one dynamic workflow run that extracts, resolves and consolidates. For its worked example, the project uses a real M&A data room fetched from public SEC EDGAR filings.